The Slack connector, which links a Slack workspace to Claude, came with four suggested uses in Anthropic's October 1, 2025 announcement. Meeting preparation means creating briefings with recent updates and key decisions. Project coordination means searching across channels to gather status updates, identify blockers and summarize progress. Onboarding support helps new team members understand ongoing projects by reviewing channel history, shared documents and related email threads. The fourth use is creating documentation from team discussions.